**I freelance on Upwork and I've never hired anyone there. I assumed the Upwork plugin for Claude was built only for companies doing the hiring. Is that right?**

No, it serves both sides. The Upwork plugin in the Claude marketplace describes two kinds of users. Clients use it to search for and hire talent, post jobs and manage contracts. Freelancers use it to find work, submit proposals and track jobs. As a freelancer, you fall in the second group, so job searching, proposals and job tracking are the uses the listing describes for you. The tool list reflects the split, with both `upwork__get_client_dashboard` and `upwork__get_freelancer_dashboard`.